The `oss-review` skill in the ip-legal plugin of Anthropic's claude-for-legal repository gives Claude a memo block for each classified dependency. It names package, version and license, then the classification, an obligations checklist for the deployment model, a risk rating and a recommendation:

```markdown
### [package@version] — [License]

**Classification:** [Permissive / Weak copyleft / Strong copyleft / Public domain / Non-OSI / Unknown]

**Obligations for our deployment ([SaaS / binary / internal / embedded]):**

**Risk:** 🔴 Critical | 🟠 High | 🟡 Medium | 🟢 Low

**Recommendation:** [Comply with obligations | Replace with [alternative] | Remove | Attorney review before shipping | Seek commercial license from [vendor]]
```

Checklist items go under the obligations line.